The settings screen of a screenwriting tool has a dropdown for picking a Claude model. Its developer is adding a remote script-archive tool server and wants to grey out any model not listed as working with it.

The feature involved is the MCP connector (beta), which connects the Messages API to remote Model Context Protocol (MCP) servers. It supports these twenty models:

- `claude-fable-5-2`, `claude-fable-5-1`, `claude-fable-5`
- `claude-mythos-5-2`, `claude-mythos-5-1`, `claude-mythos-5`, `claude-mythos-preview`
- `claude-opus-5-6`, `claude-opus-5-5`, `claude-opus-5`, `claude-opus-4-8`, `claude-opus-4-7`, `claude-opus-4-6`, `claude-opus-4-5-20251101`
- `claude-sonnet-5-6`, `claude-sonnet-5-5`, `claude-sonnet-5`, `claude-sonnet-4-6`
- `claude-haiku-5-5`, `claude-haiku-4-5-20251001`

She keeps those IDs selectable whenever a request includes `mcp_servers`. Two of them, `claude-opus-4-5-20251101` and `claude-haiku-4-5-20251001`, carry a date suffix, which she copies exactly.